**`schema_enforcement_failed` under OpenAI SDK compatibility**

`schema_enforcement_failed` is the stop reason that Claude models later than Claude 5.5 can return when structured output doesn't match its schema. With OpenAI SDK compatibility, the stop appears as a `finish_reason` of `length`. That is the value also used when a response stops at the token limit, so the two cases share one `finish_reason`.